# Exercise: translate a request log into IAM actions for Claude Platform on AWS

An evaluation service that calls Claude Platform on AWS produced the request log below. Each route is authorized by an AWS IAM action under the `aws-external-anthropic` prefix. Name the action for every line before reading the answers.

```text
1  GET    /v1/models
2  GET    /v1/models/{id}
3  GET    /v1/agents
4  GET    /v1/agents/{id}/versions
5  POST   /v1/files
6  POST   /v1/messages/count_tokens
7  POST   /v1/messages
8  POST   /v1/messages/batches
9  GET    /v1/messages/batches
10 GET    /v1/messages/batches/{id}/results
11 POST   /v1/messages/batches/{id}/cancel
12 DELETE /v1/messages/batches/{id}
13 DELETE /v1/files/{id}
```

## Answers

Lines 1 and 2 need `ListModels` and `GetModel`. Line 3 needs `ListAgents`. Line 4 falls under `GetAgent`, the same action that authorizes `GET /v1/agents/{id}`.

The upload on line 5 is `CreateFile`, and the cleanup on line 13 is `DeleteFile`.

Lines 6 to 8 share the `/v1/messages` path but map to three distinct actions. Counting tokens is `CountTokens`, sending a message is `CreateInference`, and submitting a batch is `CreateBatchInference`.

Line 9 is `ListBatchInferences`, which is spelled in the plural. Line 10 is `GetBatchInference`, which covers downloading results and reading batch metadata alike. Line 11 is `CancelBatchInference`, and line 12 is `DeleteBatchInference`.

## Follow-up

Suppose the service later adds `GET /v1/files` and `GET /v1/skills`. Neither collection route maps to any action named above, so the service also needs `ListFiles` and `ListSkills`.